Suppose workloads running as the IAM role `inference-worker` in AWS account `123456789012` should call the Claude API as an Anthropic service account through Workload Identity Federation (WIF). The configuration references an issuer (`fdis_...`), targets a service account (`svac_...`), names a workspace (`wrkspc_...`), and gives an OAuth scope and token lifetime:

```json
{"name": "prod-inference", "issuer_id": "fdis_...", "match": {"subject_prefix": "arn:aws:iam::123456789012:role/inference-worker", "audience": "https://api.anthropic.com"}, "target": {"type": "service_account", "service_account_id": "svac_..."}, "workspace_id": "wrkspc_...", "oauth_scope": "workspace:developer", "token_lifetime_seconds": 600}
```

An object of this kind is a federation rule.